**`use_sticky_comment` in Claude Code Action**

`use_sticky_comment` is a feature of Claude Code Action (`anthropics/claude-code-action`) that only works with claude[bot] authentication, the action's built-in authentication under which comments are posted as claude[bot]. In a workflow that supplies a custom `github_token`, sticky comments won't update properly. The reason is that they expect the claude[bot] username, while a custom token makes comments appear under another name.